Tom is a retired teacher opening Claude Duet for Mac for the first time. He entered his email address, clicked the link that arrived, and is now looking at a page with a number on it while the app still waits.

He is one step from finishing. For email sign-in, the user clicks "Sign in" in the email that Anthropic sends, and the page that opens shows a six-digit code. Typing that code into Claude Duet completes the process.

Email is one of three sign-in methods in Claude Duet for Mac. The others are Google and an organization's single sign-on. Users must be 18 or older, and macOS may ask to share the user's age range before sign-in begins, so a prompt about age at this stage is expected.